Ingrid inherits a TypeScript connector that lets AI models use her publishing house's manuscript tracker. It depends on an older library, and she is weighing an upgrade.

The mcp-builder skill in Anthropic's anthropics/skills GitHub repository, a guide to building MCP (Model Context Protocol) servers that give LLMs tools for external services, has two TypeScript guides. The TypeScript Implementation Guide (SDK v2), for `@modelcontextprotocol/server`, covers project setup and the server factory, tool design with Zod 4 schemas, and a complete example serving stdio and Streamable HTTP, plus bearer auth. It also covers resources, prompts and notifications, a self-check script for the built server, and a v1 → v2 translation table with migration steps and a quality checklist.

A separate v1 guide serves existing `@modelcontextprotocol/sdk` projects. Ingrid would use that one if she stays, and the v2 guide's table and migration steps if she moves.